Three separate controls matter to an administrator tightening customization in Claude Code. Choosing the marketplaces that users may install plugins from is the job of `strictKnownMarketplaces`. Refusing the command-line flags that sideload plugins, agents, and MCP servers for one run is handled by `disableSideloadFlags`. Both are meant to be combined with the managed setting that blocks user and project skills, agents, hooks, and MCP servers, which is `strictPluginOnlyCustomization`.